Managed Agents data residency, in which `inference_geo` is pinned in an agent's model configuration to set where its model requests are served, appears as available on two platforms: the Claude API and Claude Platform on AWS. A third platform, Claude Models on Google Cloud (Anthropic managed), has data residency listed for the Messages API alone. On Claude Platform on AWS, workspace geo is not configurable and Managed Agents sessions run with workspace geo `"us"`.